Archive Deployment is an operation in the beta Deployments API, part of the Claude API. It archives the deployment whose identifier appears in the URL. The request uses the POST method, and its path is the single-deployment path `/v1/deployments/{deployment_id}` with the suffix `/archive` added at the end.

```http
POST /v1/deployments/{deployment_id}/archive
```